**Q: Are plugins still beta-only in the Anthropic Python SDK? I keep the `ce-plugins-2026-09-01` header around, and my call to `set` for installation settings broke.**

Plugins and plugin marketplaces became available outside beta in version 2.21.0 of the Anthropic Python SDK, released on 2026-12-14. The API no longer needed the `ce-plugins-2026-09-01` beta header, and the beta plugins methods and commands stopped sending it.

Your broken call comes from a rename in that release. In the SDK libraries and the CLI, the beta method and command that write a plugin's installation setting were renamed from `set` to `update`, the name that they have outside beta. Change the call to `update`.